**Our nightly job runs unattended with nobody there to click anything. Will Google's consent prompt stall its SDK calls to Claude Models on Google Cloud (Anthropic managed)?**

It won't. Google's consent screen is the page that might ask a person to allow the Claude Console when they open it, and it applies to the Claude Console alone. API and SDK calls that your own code makes to Claude Models on Google Cloud (Anthropic managed) aren't subject to it, so your job has no such prompt to wait on. Even among Claude Console users, some never meet the screen: people who sign in with Workforce Identity Federation don't get it.